**Q: We'd like to add graph-based search next to vector and BM25. How much of the Retriever do we have to rewrite?**

The design lets you add it by writing the new index alone. In the multi-index RAG (retrieval-augmented generation) pipeline from Claude Academy's Building with the Claude API course, every index implements the same `SearchIndex` protocol, which consists of an `add_document()` method and a `search()` method. Give your graph-based index those two methods and pass it to the Python `Retriever` along with the others; the constructor, `def __init__(self, *indexes: SearchIndex)`, accepts any number of indexes.

The `Retriever` then includes the new index automatically in reciprocal rank fusion, the step that merges the ranked lists. A keyword-based index or a specialized domain index is added the same way.